**Creating and listing Stytch projects from an AI assistant**

Making a new Stytch project and seeing which projects exist are the two project-level operations available to an AI assistant through Stytch's plugin in the Claude marketplace. Creation goes through `createProject`, and listing goes through `listProjects`. No tool for updating or deleting a project appears among the listed tools. Both project tools belong to the Stytch MCP Server, the server through which assistants manage a Stytch Project programmatically.